# Patching a work item's metadata on the Claude API

A work item is a unit of work in a self-hosted environment. To change the metadata attached to one, call the beta Update Work Item endpoint of the Claude API:

`POST /v1/environments/{environment_id}/work/{work_id}`

Both path parameters, `environment_id` and `work_id`, are strings. The update merges with what is already stored.

**Step 1. Decide what each key should do.** The `metadata` body parameter is a patch, a map of strings. A key set to a string is upserted, meaning that it is inserted or updated. A key set to null is deleted. Leaving `metadata` out of the body preserves the existing metadata.

**Step 2. Pick the credential.** Authenticate with a Claude API key. The endpoint rejects the environment key, and it also rejects the work item's own `secret`. On Claude Platform on AWS or Claude Models on Google Cloud (Anthropic managed), use that platform's credentials instead.

**Step 3. Send the request.** This curl command sets the key `foo`:

```bash
curl https://api.anthropic.com/v1/environments/$ENVIRONMENT_ID/work/$WORK_ID \
    -H 'Content-Type: application/json' \
    -H 'anthropic-version: 2026-10-21' \
    -H 'anthropic-beta: managed-agents-2026-04-01' \
    -H "Authorization: Bearer $ANTHROPIC_API_KEY" \
    -d '{
          "metadata": {
            "foo": "string"
          }
        }'
```

To remove `foo` later, send the same request with this body:

```json
{"metadata": {"foo": null}}
```

**Step 4. Read the result.** A successful call returns a `BetaSelfHostedWork` object, the work resource itself, which carries a `metadata` field.